**Q: Does `surfaces` work for any tool in Claude Desktop's `disabledBuiltinTools`? I tried it and got a configuration warning.**

It doesn't. In Claude Desktop on third-party (3P), only `WebSearch`, `WebFetch`, and single-site entries such as `WebFetch(domain:example.com)` take `surfaces`, the field that limits a removal to the Claude tab (`"claude"`) or to Code sessions (`"code"`). Objects require version 19.9903.0 or later.

Two mistakes produce the warning: an object that names some other tool, and an object whose `surfaces` holds neither `"claude"` nor `"code"`. In both cases the tool is removed everywhere.

Also check how Web Fetch is set up. While you route it through your own MCP server, an object for `WebFetch` changes nothing, and Web Fetch stays on in every part of the app.